The PHP storefront and the Go worker at an e-commerce copywriting service both need to verify that a merchant was recorded as qualifying. The worker reports a record with a vague-looking type, and the team wonders whether it has to be redone.

For Enterprise Frontier Safeguards (EFS) on Claude Platform, that record is the eligibility mark, and it's read from the merchant's user profile. Retrieve the profile with the `platform-efs-attestation-2026-11-05` beta, since the field might be empty without it. The field's name depends on the SDK language:

| Language | Field |
| --- | --- |
| Java, PHP | `policyAttestations` |
| C#, Go | `PolicyAttestations` |
| Others | `policy_attestations` |

A mark made in the Claude Console might have the type `unspecified`, and such a mark still counts. Both services should accept it as a valid mark.